**How to move or create a design system for Claude Design**

Claude Design, Anthropic's product for producing on-brand visuals, relies on a design system to make its output look like a particular company's work. A design system here means material such as real components, fonts, colors, and brand guidelines. The standalone site at claude.ai/design closed on December 14, 2026, and the integrated Claude Design has a revamped Design Systems feature.

**To bring over a design system that already exists:**

1. Open the Artifacts page in Claude and move the design system from there.
2. After the move, choose "Finish setting up." Claude then reorganizes the files so that you can preview and edit them. This can't be undone.
3. Manage the result in Settings > Design Systems.

**To create a new design system, pick one of two routes:**

1. Use Claude Code. This route works best for organizations with existing React design systems.
2. Use any conversation with Claude. This route works best for brand design systems made of fonts, colors, and brand guidelines.

Each design system becomes an artifact, and Claude can use it in any conversation, including in Claude Code. You aren't limited to a single system, since Claude Design can bring in one or several from a GitHub repo, design files, a local codebase, or raw uploads. When it designs, Claude builds with your components, checks its output against the design system, and makes corrections before you see the result.